Archiving a session and having the agent halt a run look identical in the final event of a Claude Managed Agents (beta) dynamic workflow run. Both yield `workflow_run.status_ended` with no error details and no hint of which one happened, under `result.type: "stopped"`. Error details exist only for a run that was unable to finish. They are nested inside `result`, so reading `error` directly off the event finds nothing. The path is `result.error`, available when `result.type` is `"error"`.